Back from a week away, a customer success manager wants to ask Claude what was decided about a client while he was out. He does not want to paste in full meeting transcripts or wire several tools together.

Zoom Agentic Search serves this need. Anthropic added it to Claude Marketplace, its catalog of partner tools and services, in an announcement on November 4, 2026. Anthropic says that it answers questions inside Claude using the latest meeting summaries, work conversations, documents and connected third-party sources.

The results are permission-aware, meaning that they take access permissions into account. Teams get them without analyzing raw transcripts or chaining tools together, the two chores that the manager hoped to skip. His company can request to buy from Zoom's listing among the productivity apps on Claude Marketplace.